Claude Tag runs hourly checks at Carvana, the online car retailer, according to Anthropic's customer case study. These checks catch failing pipelines and stale feature flags, and Claude Tag starts the fixes. Some Carvana teams schedule it this way because not every issue needs to interrupt an engineer in real time. Alex Devkar, Carvana's SVP of Engineering and Analytics, said the approach costs less than continuous monitoring.